To remove the human-readable label from a Claude API telemetry destination (an OpenTelemetry export target), an update request sends `null` for the name. An empty string falls outside the allowed length, which runs from 1 to 255 characters. Renaming uses the same field with a string in that range. The field in the Update a Telemetry Destination request body is `display_name`, and this body clears it:

```json
{"display_name": null}
```